The example `/first-week-plan` skill in Claude Academy's HR tutorial includes three review aids in each plan it drafts for a new hire. It marks anything still to confirm, cites the files it used, and lists its assumptions at the end. A skill in Claude is a saved set of instructions for one task, and these requirements form the third step of this one. Citations let the HR reviewer trace each point, and the stated assumptions show where context may be missing.